A corporate trainer at a food manufacturer has built a company-wide session that tours every menu, then explains folder permissions, then ends with questions. In rehearsal, colleagues leave without having made anything.

For Claude Cowork, where users delegate multi-step tasks to Claude, the introductory format is the All-Staff 101 session: a 30–60 minute workshop in which every attendee completes a real delegation-style task before the session ends. The task should produce a deliverable, not just a chat response.

The interface and file access are still covered, but in the context of completing that task rather than as standalone steps. File access means selecting the folders that Cowork can read from and write to, and local files require the Claude Desktop app. In the trainer's redesign, attendees pick a folder because their task needs it, and each leaves with a finished document.